**Getting rid of the MCP Inspector's plaintext secrets file**

The MCP Inspector will clean up its unencrypted `~/.mcp-inspector/secrets.json` by itself once it can reach a keychain again: the next time it starts, the stored secrets move into the keychain and the file is removed. Two routes make a keychain available. One is to run the Inspector within a desktop session. The other is to install libsecret and keep a Secret Service running, such as `gnome-keyring`.